Suppose two services both use Claude, one through a cloud platform's own endpoint and one by calling the Claude API directly. The first presents that platform's credentials; on Claude Models on Google Cloud (Anthropic managed), for instance, those are Google Cloud credentials. The second can trade a JWT from its identity provider for a short-lived Anthropic token. Only that direct caller follows the setup steps for Workload Identity Federation.